**Questions from a chat interface team adopting async tools**

Async tools on the Claude Messages API let an application answer a slow tool call with a `tool_result` whose `status` is `"running"` and send the outcome later. Claude calls a declared wait tool, `wait`, when it has nothing else to do or say until a result arrives. The feature needs no beta header of its own.

*We render every `text` block. Is that all of Claude's text?*
Not always. On some Claude models, text written ahead of a tool call can come back as a `thinking` block instead, and `wait` counts as a tool call here. At the default `thinking.display` on those models, the block is empty.

*Why does that matter more with async tools?*
Picture a lint job and a build running together. The lint job finishes, Claude summarizes it, and then Claude calls `wait` for the build. The summary precedes a tool call, so it may never arrive as a `text` block.

*What do we do if users must see that summary?*
Give Claude a tool whose job is to send the user a message. Anthropic's sample is named `send_to_user`, and it isn't specific to one model. It makes delivery more likely, although Claude can still write text and then call `wait`.

*A user noticed a short label for a job in Claude's answer. Did we leak a call ID?*
It may be the reference that the API gives each async call in the text it adds to results. That reference is not the call's `id`. Only Claude uses it, and your code neither sends nor parses it. It can show up in Claude's responses or thinking, where anyone with read access, including your users, can see it. For that reason it doesn't prove that a result is real.